**Tried `"disabled"`, `"enabled"` and `"between_tools"` on Claude Fable 5.2. All 400. What's left?**

Only adaptive thinking, the mode in which Claude determines whether and how much to think. You get it by sending `thinking: {"type": "adaptive"}` in the Messages API request or by sending no `thinking` field at all.

Fable 5.2 isn't unusual here. The same rule covers Claude Fable 5.1, Fable 5, Mythos 5.2, Mythos 5.1, Mythos 5, Opus 5.6, Opus 5.5 and Sonnet 5.6: each of them answers those three types with a 400 error.

If you were after lower cost or latency, reduce effort at `output_config.effort`, which scales down the whole response, thinking included. If you only wanted the thinking text out of responses, set `display` to `"omitted"`.